**First time wiring up cache diagnostics on the Claude API. On turn one there's no earlier message to point at, so what do I send?**

Send the `diagnostics` object anyway, with a null reference:

```json
"diagnostics": {"previous_message_id": null}
```

Then include `diagnostics` on every later turn. The reason dates to September 9, 2026, when the API began storing a request's fingerprint only if the request includes that object. A request carrying only the `cache-diagnosis-2026-04-07` beta header was still accepted, but no fingerprint was stored for it. When a later turn points `previous_message_id` at such a request, the result is `previous_message_not_found`. The header itself stopped being required on September 23, 2026.